# The AI Fluency for pK-12 Train the Trainer Kit

The Claude Academy course "AI Fluency for pK-12: Train the Trainer" is built for facilitators, meaning people who will lead an AI Fluency session for educators who teach pre-kindergarten through grade 12. Its kit collects everything needed to run such a session in one place, and a first review of it takes roughly 10 minutes.

Three pieces make up the kit, and each arrives ready to use.

**The deck** is the workshop itself. It contains the full session, laid out slide by slide, and can be projected as it stands.

**The facilitator guide** supports the person presenting. For every slide in the deck, it supplies the key points and the setup for the activities, so that the facilitator can lead the session with confidence.

**The learner workbook** goes to the audience. It is a hands-on companion that the facilitator gives to the teachers in the session, so that they practice the 4Ds themselves.

The three pieces serve different readers: the room watches the deck, the facilitator reads the guide, and each participating teacher works in the workbook.

The kit is based on the AI Fluency Framework, which was developed by Prof. Rick Dakan of Ringling College of Art and Design and Prof. Joseph Feller of University College Cork.